With a stopwatch and a spreadsheet, the developer of a garden-planning app tries to judge whether Claude is reusing the long plant catalog that she marked for caching. Response times jump around too much to prove anything.

The Claude API reports prompt caching activity on the response itself. In the Anthropic Ruby SDK, the message's `usage` object has two relevant fields: `cache_creation_input_tokens`, for input tokens that went into creating a cache entry, and `cache_read_input_tokens`, for input tokens read from one. Logging both on repeated requests verifies hits directly.

```ruby
message = client.messages.create(
  model: :"claude-opus-5-6",
  max_tokens: 16000,
  system_: [
    { type: "text", text: plant_catalog, cache_control: { type: "ephemeral" } }
  ],
  messages: [{ role: "user", content: "What grows well in shade?" }]
)

puts message.usage.cache_creation_input_tokens
puts message.usage.cache_read_input_tokens
```